Before a board meeting, the finance lead at a mid-sized manufacturer has four jobs on his list. He needs a valuation based on future cash flows, a comparison with similar companies, a rough structure for a possible buyout, and a second look at the spreadsheet and slides his team prepared. The Financial Analysis plugin for Claude, offered in the Claude marketplace, names each of these uses. According to its listing, the plugin is used to build DCF (discounted cash flow) models, run comparable company analysis, structure LBOs, and review financial models and pitch decks. The review use covers both his team's model and their presentation. He can add the plugin through the Add to Claude button on its marketplace page and then ask for each task in plain language.